**Q: The MCP server I'm connecting to Claude says I must register my own OAuth client, and its form wants a redirect URL. What goes there?**

Register this as the redirect URL for that client:

```
https://claude.ai/api/mcp/auth_callback
```

Then, while adding the custom connector in Claude, set Sign-in method to "OAuth" and select "Your own OAuth client." Enter the client ID. Enter the client secret too if the server issued one; it's needed only in that case. These steps are the same on individual Pro and Max plans and when the connector is added for a Team or Enterprise organization. "Your own OAuth client" is meant only for remote MCP servers like yours, whose documentation says they require a client you register yourself.